**Q: IAM role granted, credentials sorted. Anything else on the checklist before calling Claude Models on Google Cloud (Anthropic managed)?**

Yes. An authorized identity, meaning one with `roles/claude.user` on the project and Application Default Credentials, is only part of the list. Calls to Claude Models on Google Cloud (Anthropic managed) also require:

- A Google Cloud project with an active subscription.
- An Anthropic organization for that project whose setup is complete.
- Your project ID.
- Your workspace ID, which starts with `wrkspc_` and appears in the Claude Console under **Settings > Workspaces**.

If you're developing locally, install the gcloud CLI as well. Subscribing alone doesn't satisfy the list, so confirm that the organization setup was actually finished.